**Requests that the cost tracker never logged**

Sam handles spend reporting for an internal coding agent. His tracker adds up what it reads from the message stream. After a teammate added a "how full is the session" meter, Sam noticed outgoing API requests that had no matching line in his tracker.

The meter calls `ClaudeSDKClient.get_context_usage()` in the Python Agent SDK. To build the `ContextUsageResponse` that it returns, Claude Code sends several requests to the token-counting API. Those requests don't appear in the message stream, so any cost tracking that reads the stream won't see them.

On the Anthropic API, token counting isn't billed, so for Sam's deployment there the unlogged requests add no charge. That statement covers the Anthropic API specifically. He can keep his stream-based tracker and note that each call to the meter produces several requests outside it.